A marketing designer's public interactive demo, a published Claude artifact, stopped loading on Monday and was back on Wednesday. She asks the organization's admin what happened.

The admin can check the Compliance API activity feed for two types:

```
GET /v1/compliance/activities?activity_types[]=claude_published_artifact_deleted&activity_types[]=claude_published_artifact_restored
```

`claude_published_artifact_deleted` means that the artifact was deleted or unpublished. Its creator, an organization admin, a Compliance API call or Anthropic can each be behind it; Anthropic might act, for example, over a policy violation. Several of these activities can exist for one artifact, such as when the deletion was retried, so their number is not a count of artifacts removed. `claude_published_artifact_restored` means that Anthropic made an artifact it had unpublished available again, which reverses any deletion activity recorded for that artifact.